`display_name` may be supplied or left out when you create a custom Agent Skill on Claude Platform. Left out, it derives from the `name` in the Skill's `SKILL.md` frontmatter. Supplied explicitly, it can be as long as 255 characters. Uniqueness is not demanded, so another Skill in the same workspace can use the same value.